`{"type": "adaptive"}` is the value of the Messages API `thinking` parameter that turns on adaptive thinking, so Claude decides per request whether and how long to reason. One request written this way works on models that think by default and on models that think only when asked. This Python SDK example prints only text blocks:

```python
client = anthropic.Anthropic()

response = client.messages.create(
    model="claude-opus-5-6",
    max_tokens=16000,
    thinking={"type": "adaptive"},
    messages=[{"role": "user", "content": "Why might adding one month to a date fail?"}],
)

for block in response.content:
    if block.type == "text":
        print(block.text)
```